**Get Workspace (Claude API, beta)**

Get Workspace is an endpoint of the Claude API, listed in the beta part of the API reference under organization workspaces. It retrieves a single Workspace, chosen by the ID placed at the end of the path. The HTTP method is GET, and the route is:

```
GET /v1/organizations/workspaces/{workspace_id}
```

Replace `{workspace_id}` with the ID of the Workspace to look up. Each call to Get Workspace concerns only that one Workspace.